**Q: We've run GitLab Feature Flags for years and want to move our codebase onto Unleash proper. Can Claude Code help with the switch?**

The Unleash Feature Flags plugin for Claude Code has a skill dedicated to this job, named `migrate-gitlab-flags`. It migrates a codebase from GitLab Feature Flags to a modern Unleash v8 server. Part of its work is taking an inventory of the flags and strategies. The skill ships in the plugin alongside `featureops`, which handles flag management with Unleash such as creating flags, planning progressive rollouts and cleaning up stale flags. Both skills are backed by a bundled Unleash MCP (Model Context Protocol) server that runs on your computer.